**When I ask Salesforce in Claude to prep me for a meeting, does it just look at the Salesforce record?**

It draws on more than that. Asked to prep for a seller's next meeting, Salesforce in Claude pulls the brief from three places: Salesforce, Slack, and email. The brief covers the open opportunities and where each one stands, what the account team discussed that week, threads that haven't been answered, and questions still open from previous calls. There is one further step during call prep. If Claude finds stakeholders in those threads who are not yet in Salesforce, it adds them as contacts on the account.